Picking up an earlier conversation whose transcript was mirrored to S3 takes two values in the Claude Agent SDK for Python: the store object that holds the transcript and the ID of the previous session. Both go into the options passed to `query()`, where `store` is a `SessionStore` adapter such as a copied `S3SessionStore`:

```python
options = ClaudeAgentOptions(
    session_store=store,
    resume="previous-session-id",
)

async for message in query(
    prompt="Continue where we left off",
    options=options,
):
    ...
```

The store belongs in `session_store`, and the session ID belongs in `resume`.